Before merging a change to a slide-deck generator, a team fills in its routine release checklist, which records the data-handling status of each API feature in use. The change makes slide text appear piece by piece while Claude is still writing the argument of a `create_slide` tool, rather than all at once.

The feature behind that change is fine-grained tool streaming, enabled by setting `eager_input_streaming` to `true` on the user-defined tool in a streaming Messages API request. It sends tool input to the client without server-side buffering or JSON validation. For the checklist, its zero data retention (ZDR) status is Eligible, with a qualifier that belongs in the entry: restrictions apply to Covered Models. The feature being available on every model therefore does not mean its ZDR eligibility is unrestricted on every model. The applicable endpoint is `/v1/messages`.

The client should also expect partial or invalid JSON and guard its parse.